`version` is an integer field on a Claude Managed Agents list item on Amazon Bedrock (beta) that tells which version of the agent the item shows. It starts at 1 and goes up when an update changes the agent. In results from `GET /anthropic/v1/agents`, it is the agent's current version. In the list of one agent's versions, every item carries a different version.

```json
"version": 1
```